**I have one boring, repetitive change to make across a huge number of files. Can Claude Code split it up for me, or do I have to juggle the sessions myself?**

The `/batch` command in Claude Code is built for one big mechanical change across many files. Describe the change after the command:

```text
/batch migrate every handler to the v2 response helpers
```

Claude Code breaks the work into 5 to 30 units and shows you the plan. After you approve that plan, every unit gets its own worktree, meaning a separate fresh checkout where its edits can't collide with those of the others. Each unit then opens a PR or reports what happened.